If Claude's replies to similar requests come back in differing forms, the prompt offers several places to intervene. A developer can define the layout exactly, include a sample of good output, or base the answer on retrieved content. Writing the first part of the `Assistant` turn is another option, though not on Claude Mythos Preview or on Claude 4.6 and later models. These are Claude Platform's output consistency techniques: format specification, constraining with examples, grounding in retrieval and prefilling.